**Q: I don't have Claude Code on my laptop and don't plan to install it. Does that lock me out of the Claude Code GitHub Action?**

No. Manual setup exists for that situation. You install the Claude GitHub App, add the authentication secret, and copy the workflow file into your repository yourself, without running the `/install-github-app` command.

Manual setup of the Claude Code GitHub Action is the right path in three cases:

- You don't run Claude Code locally.
- You tried quick setup and the `/install-github-app` command failed.
- You want full control of the workflow files.

Your case is the first one. You still need admin access to the repository, the same as with quick setup.